A security consultancy has an internal malware-triage tool on Claude Platform on AWS. It already takes part in Anthropic's Cyber Verification Program, and its other organizations are enrolled in further Anthropic access programs. The team lead worries that a new enrollment will clash with one of them.

The new enrollment is Enterprise Frontier Safeguards (EFS), a beta offering, and the concern is partly justified. EFS can't be combined with some Anthropic access programs. The Cyber Verification Program is not among the conflicts: it can be combined with EFS.

For the remaining programs, the team lead should tell the Anthropic account team, or Anthropic support, which programs the company's organizations use. That list should cover each of the company's organizations, not only the one that runs the triage tool.